tfcompat has two prerequisites: Go, and Terraform 1.15 or later. It is the breaking-change check in the anthropics/terraform-provider-anthropic repository, and it is started with `go run` from the repository root. Once running, it builds the Anthropic Terraform provider from the base and the head of a change and uses Terraform's validate and plan on the same configurations under both builds.